A Claude organization data export, run by the Primary Owner of a Team or Enterprise plan, does not bring back deleted content. Messages, files, and projects that were deleted from the account are absent from any export initiated after the deletion. This holds for both ways content can be removed: manual deletion by individual users, and deletion carried out through enterprise retention settings.